# The competitive-brief skill in Anthropic's Marketing plugin

Anthropic's knowledge-work-plugins repository on GitHub contains a Marketing plugin, designed primarily for Cowork, Anthropic's agentic desktop application, and also usable in Claude Code. One of its skills, competitive-brief, researches competitors and produces a structured analysis of them. The analysis compares positioning, messaging, content strategy and market presence, and it identifies content gaps, opportunities and threats.

The skill's description names three occasions for using it. The first is building sales battlecards. The second is looking for positioning gaps and messaging angles that competitors haven't claimed. The third is assessing the impact after a competitor makes a move.

A user starts the skill with its slash command, followed by an argument. The argument hint is "<competitor or market segment>":

```
/competitive-brief <competitor or market segment>
```

The command is not the only trigger. A request for a competitive analysis, competitor research or a market comparison also triggers the skill.

Only one input is required: the name of at least one competitor. Context about the user's own company or product is optional, although the skill recommends it. That context consists of what the user sells and to whom, the user's positioning or value proposition, and the key differentiators the user wants to highlight.

The finished brief begins with an executive summary. This part gives an overview of the competitive landscape in 2-3 sentences and then states a key takeaway, which names the user's biggest opportunity and biggest threat. Profiles of the individual competitors follow it.